**How to review a drafted proposal before it goes out**

These steps follow the gotchas file of the proposal-builder skill in Anthropic's Small Business plugin, which lists the mistakes Claude is told to avoid when preparing a proposal for a business owner.

1. **Look for a "not included" section.** A scope section alone is not enough. List what a reasonable customer might assume is covered but isn't, such as ductwork in the file's example. By the file's account, the list costs three lines, and scope disputes are the single largest source of lost margin in service businesses, every one starting with something that was never written down.

2. **Compare the deposit with the owner's standard.** Take the terms from past proposals instead of choosing a reasonable-sounding figure, and flag any softening. Deposit terms are cash flow: on a material-heavy job, a quiet drop from 50% to 25% can leave the owner financing the customer's equipment.

3. **Check that risk is communicated in both places.** The proposal should hold assumptions in neutral language suited to the customer. The chat message to the owner should say bluntly what is actually worrying. Blending the two either alarms the customer or keeps the owner from seeing the risk.

4. **Ask for approval of the send itself.** Tell the owner four things: who receives the proposal, the total, how it is routed, and what fires on acceptance. Then wait for a yes on that specific action. Routing the document to DocuSign because the owner said it looked good is the file's example of the mistake. The step matters because a priced proposal puts money, calendar and reputation on the line, and there is no recalling it after the customer has read it.